**I saw a curl command hitting `api.anthropic.com` for enrollment URLs. So that's what I should use with my Claude API key?**

Not for sending a customer to the Verification Portal: on the Claude API, you should create an action URL instead of an enrollment URL. Enrollment URLs are the link to create from Claude Platform on AWS.

The command you saw is the reference example for the Create Enrollment URL endpoint of the beta User Profiles API. It is a POST with an empty body, marked by `Content-Length: 0`, and Bearer authentication:

```bash
curl https://api.anthropic.com/v1/user_profiles/$USER_PROFILE_ID/enrollment_url \
    -X POST \
    -H 'Content-Length: 0' \
    -H 'anthropic-version: 2026-10-21' \
    -H "Authorization: Bearer $ANTHROPIC_API_KEY"
```

It illustrates the request shape, with the user profile's `uprof_...` ID in the path, but the action URL remains the right choice on the Claude API.